How does an agent get at its saved memories if nothing is mounted in its sandbox? That is the situation for Claude Managed Agents on Amazon Bedrock, where a memory store (beta persistent memory that lasts across sessions) has no mounted directory in the sandbox. Access goes through tools that the service runs, and developers configure it by following AWS's documentation. These service-run tools are called memory tools.